**Prompt caching on a message thread**

A message thread, a beta feature of the Claude Messages API enabled by the `message-threads-2026-08-12` header, keeps a conversation on the server for a short time. A create request uploads the full conversation, and each continue request sends only new messages plus the previous response `id`. Storing the conversation is not the same as caching it. A thread caches nothing on its own: prompt caching follows the same rules as on unthreaded requests, and the developer decides where the cache breakpoints, the `cache_control` markers, are placed.

The simplest arrangement is a top-level `cache_control` on every request. The API attaches it to the last cacheable block of that request's `messages`, so each turn reads the earlier conversation from the cache and writes the new turn into it. The field is fixed for the life of the thread, so its value must be identical each time. This Python SDK continue request repeats the value that its create request carried:

```python
second = client.beta.messages.create(
    model="claude-opus-5-6",
    max_tokens=1024,
    cache_control={"type": "ephemeral"},
    messages=[{"role": "user", "content": "When will it ship?"}],
    thread={"type": "continue", "previous_message_id": first.id},
    betas=["message-threads-2026-08-12"],
)
```

Breakpoints can also be placed on individual blocks. Those sent on the create request stay effective on all later turns when they sit on `tools`, on `system`, or on a message block before the last one. A breakpoint on the final block of `messages` writes the cache on the request that carries it, which is why caching every new turn takes a breakpoint on every request. A request that has none might still read part of the conversation from the cache.

Placement is permanent within a thread. A continue request cannot send an earlier message again, so a breakpoint that has been sent cannot be moved or removed.